After a merger, a dental-scheduling service on `example.com` wants its Claude account login to finish on the acquired brand's site at `example.net`. The homepage and all current return addresses are on `example.com`. The engineer plans to paste in the new address on launch morning.

Start earlier than that. On a live Sign in with Claude OAuth app, adding a non-local redirect URI on a domain other than the proven domain of the homepage or of a registered redirect URI starts a review. Both the new URI and the homepage must be on a proven domain, so `example.net` needs DNS proof, and DNS changes can take up to 48 hours.

During the review, people can usually still sign in, but they see the homepage's hostname in place of the app's name and logo. Sign in with Claude is a beta feature.